A technical writer copies an upgrade command from a colleague's chat message to bring Claude Code up to date on her Mac. She runs `brew upgrade --cask claude-code@latest`, and Homebrew prints `Error: Cask 'claude-code@latest' is not installed.` She uses Claude Code daily, so the message puzzles her.

Homebrew offers Claude Code as two separate casks (installable app packages), `claude-code` and `claude-code@latest`. The error appears when the upgrade command names `claude-code@latest` but that isn't the cask on the machine. To see which one she has, she runs:

```bash
brew list --cask | grep claude-code
```

She then upgrades whichever cask is printed. If the output is `claude-code`, the command is `brew upgrade --cask claude-code`. An empty result means that neither of the two casks is installed.